**I'm new to Zoom's Video SDK on Flutter and I'd assumed it only covers audio and video. Am I on my own for chat, recording and that kind of thing?**

No, the helpers go well beyond audio and video. According to the module map in the Zoom plugin, a partner-built Claude plugin in anthropics/knowledge-work-plugins, the Zoom Video SDK for Flutter has a group called "Media and session helpers". That group includes helpers for audio, video and share, but it also has a chat helper and a command channel.

Recording is covered as well: the map lists recording, live stream and live transcription helpers together. User and session helpers appear in the same group. For the two features you asked about, chat and recording, the Zoom plugin's map names a helper for each.